The team behind a real-estate listing writer searches exception text for words like "limit" to decide what to tell agents. The Claude API Python SDK makes that string matching unnecessary, because it raises distinct classes that can be caught from narrow to broad. The pattern needs the latest SDK version:

```python
client = anthropic.Anthropic()

try:
    client.messages.create(
        model="claude-opus-5-6",
        max_tokens=1024,
        messages=[{"role": "user", "content": "Describe a two-bedroom loft"}],
    )
except anthropic.EnforcedSpendLimitReachedError as e:
    print("Monthly spend cap reached:", e.api_message)
except anthropic.RateLimitError as e:
    print("Rate limited. Request ID:", e.request_id)
except anthropic.APIConnectionError:
    print("Connection failed")
except anthropic.APIStatusError as e:
    print(e.status_code, e.type)
```

The first branch handles one error code, `enforced_spend_limit_reached`. The second takes any other HTTP 429. The third handles an error with no response, such as a network failure or timeout, and the fourth receives every other error response.